A record of the pipeline's activity survives the end of a dream in Claude Managed Agents, because the session that ran this research-preview memory curation job is archived instead of deleted at the terminal state. The transcript can therefore be read later. During the run, the same session offers a live view: its event stream reveals the dream's reads and writes as they happen. The ID needed for either purpose is in `session_id`, which points at the session once the dream's status is `running`.